**Q: Strange one. The URL my Claude Managed Agents agent fetches is on an allowed domain, both in our organization's restrictions and in the tool's `allowed_domains`, yet `web_fetch` errors. The link does redirect somewhere else. Does that matter?**

It does. When the organization has domain restrictions set for the web tools, `web_fetch` returns an error result if either the organization's list or the tool's own list excludes the URL, and that check covers any URL a redirect leads to. A permitted starting address is not enough, so see whether both lists allow the redirect's destination. Search combines the lists in the same spirit: `web_search` returns only the results that the organization's list and the tool's list both allow.